**Unlink control on the Linked platforms page**

**Unlink** disconnects an app from a customer's Claude organization in Linked billing (Claude Platform, beta). A member with the Admin or Billing role opens Linked platforms in their Claude Console, clicks the app, clicks **Unlink**, and confirms in the dialog box. Anthropic then sends an email to the organization's Admin and Billing members, and the message doesn't identify who did it. The same page shows those members what the app has cost this month and lets them set its spend cap, the monthly limit on what the app can bill.